**Command to read Claude Desktop's MCP logs from a terminal?**

*Terminal person here. What do I type to see the Model Context Protocol (MCP) logs from Claude Desktop? I switch between macOS, Linux and Windows.*

Each command targets the `mcp*.log` files in Claude Desktop's log folder for that platform.

macOS:

```bash
tail -n 20 -F ~/Library/Logs/Claude/mcp*.log
```

Linux:

```bash
tail -n 20 -F ~/.config/Claude/logs/mcp*.log
```

Windows, in PowerShell:

```powershell
type "$env:AppData\Claude\logs\mcp*.log"
```

The macOS and Linux versions use the same `tail -n 20 -F` invocation and differ only in the path. On Windows the command is `type`, run from PowerShell, with the folder reached through `$env:AppData`.